**The `mode` input of Claude Code Action**

`mode` was an input of Claude Code Action v0.x that a workflow author set by hand, with values such as `"tag"` for interactive @claude mention workflows and `"agent"` for automation workflows. It is deprecated in v1.0. No input replaces it: the mode is auto-detected, and the action chooses automatically based on context. A v0.x step looked like this:

```yaml
- uses: anthropics/claude-code-action@beta
  with:
    mode: "agent"
    direct_prompt: "Review this PR for security issues"
    anthropic_api_key: ${{ secrets.ANTHROPIC_API_KEY }}
```